**Previously hidden files appearing in Claude Code searches**

Files that an ignore file once kept out of search results may turn up after an update to Claude Code 2.1.334, which was released on December 1, 2026. That is the outcome of a deliberate change: in some sessions, fewer ignore files are applied than before. The tool that changed is Grep.